The wrapper scripts `cma-with-egress` and `cma-with-repositories` take effect in a custom sandbox image for a self-hosted Claude Managed Agents server when they prefix the worker's command:

```bash
cma-with-egress cma-with-repositories ant beta:worker run ...
```

Written this way, both run before the worker does. `cma-with-egress` points the session's tools at the egress gateway if the server has one, and `cma-with-repositories` clones the session's repositories. An image that runs `kubernetes/sandbox/worker.sh` from the release archive needs no such prefix, since that script launches the worker in this form already.